**Q: Which admin toggles get users' skills and plugins across from Claude Desktop on a cloud provider to Claude Enterprise?**

Open **Organization settings > Plugins & skills > Policy** before the migration. Two settings there matter: **User-created skills** and **Skill and plugin security scanning**.

Skills migrate only with both turned on. Plugins and plugin marketplaces need only **User-created skills**. If your organization uses custom roles, also grant those roles the skills permissions in **Organization settings > Roles**.

Two exceptions apply. A HIPAA-ready organization migrates no skills, plugins, or plugin marketplaces. Where scanning is locked off for a reason other than HIPAA, such as zero data retention, skills don't migrate, although plugins and plugin marketplaces do.